**I've been searching Claude's reply for words like "fixed" to decide whether a text editor session is over. Is there a more reliable signal?**

Read `stop_reason` on the Messages API response, since it shows whose turn it is. Take an exchange in which `claude-opus-5-6` repairs a syntax error in `primes.py` with the text editor tool (`str_replace_based_edit_tool`, type `text_editor_20250728`).

The response that requests a `str_replace` has `"stop_reason": "tool_use"`. It holds some text plus a `tool_use` block, and the application must carry out that edit and return a `tool_result`. The response after the result has `"stop_reason": "end_turn"` and contains only a text block, Claude's final explanation of the fix, with no further tool call for the application to run.